Retailers use a cosmetics brand's copywriting tool, built on Claude Opus 5.6, to draft shop listings. When a trademark campaign starts mid-session, the app prepends "keep product names in English" to the retailer's next message, and the retailer then asks for everything in French.

Text in a `user` message does get followed, but Claude Opus 5.6 treats it as coming from the end user. The Messages API gives the brand a stronger channel, the mid-conversation system message. The `system` role stands for the application operator, and when system and user instructions conflict, the system instruction takes precedence. A constraint that must survive a contrary request therefore belongs in that role:

```python
messages.append({"role": "user", "content": "Translate all of it into French."})
messages.append({"role": "system", "content": "Keep product names in English."})
```

On a model without mid-conversation system messages, migrate to a supported model or use the top-level `system` field.